At an insurance brokerage, customer conversations start as phone calls, sometimes pass through a contact center, and end in video meetings, all on Zoom. Marisol, who builds the firm's tooling, can't follow one customer's path across those systems when a complaint comes in.

The event and state handling step in the preflight runbook of the Zoom plugin's `general` skill addresses this. It says to store cross-system identifiers, namely meeting, session, call and engagement IDs, for traceability. With those IDs saved, Marisol has what she needs to trace a conversation from one product to the next.

The same step says to keep use-case assumptions explicit when combining multiple Zoom products. If her code assumes that every meeting follows a call, for example, she writes that assumption down instead of leaving it implied.